Before adding a second server, the Go developer behind a laundromat-chain assistant lists what still has to be built around the code that renews each owner's Claude credentials.

That code comes from Anthropic's full refresh sample for Linked billing (Claude Platform OAuth, beta), which leaves these parts to the developer:

- a lock that all replicas share, since the sample's own lock doesn't reach other replicas
- the wait and resend after a `429` or a `503` refusal, which the sample reports as an error
- a pause of the other customers' refreshes, on every replica, after a lost refresh

The functions that read and write the app's secret store are also the developer's to write: `loadTokens()` and `saveTokens()` in Go, TypeScript, Java and PHP, `load_tokens()` and `save_tokens()` in Python, and `LoadTokens()` and `SaveTokens()` in C#.